The cloud browser is Claude's browser on Anthropic's servers, in beta and rolling out gradually on Pro, Max, and Ultra plans. Taking control of it has four steps:

1. Open it from its card in the chat or task.
2. Select "Take control."
3. Complete the step, such as signing in.
4. Select "Hand back to Claude," or "Hand back" on iPhone and Android.

Claude can't use the browser during step 3, but it can see what is entered.